**Q: My Java chat app shares one Anthropic client across many chats. Can I label a single Claude call with the chat it belongs to for tracing, without building a new client each time?**

Yes. The Anthropic Java SDK accepts an OpenTelemetry conversation ID in the request options of an individual call. Build an `OpenTelemetryRequestOptions` with `conversationId(...)`, wrap it in `RequestOptions`, and pass that as the second argument to `create`:

```java
var message = client.messages().create(params, RequestOptions.builder()
    .openTelemetry(OpenTelemetryRequestOptions.builder().conversationId("conv_42").build())
    .build());
```

Here `params` holds your message parameters and `"conv_42"` is an example ID to replace with your own. `RequestOptions` comes from `com.anthropic.core`, and `OpenTelemetryRequestOptions` comes from `com.anthropic.core.opentelemetry`.